Sometimes a program takes a set of option values its own code needs ruled out, and neither an error, a warning nor any documentation mentions it. Two mutually exclusive features might then have no defined winner, attack surface that should be off according to the combination might stay reachable, or an enabled feature might stop being usable while its code can still be reached. The Claude Security plugin for Claude Code labels these inconsistent combinations, the second class of finding in its Configuration Interaction Audit.